**`--ablation <mode>` in `claude plugin eval`**

`--ablation <mode>` controls whether Claude Code's `claude plugin eval` command also runs each test case without the plugin, in order to measure what the plugin adds. The mode `none` runs a single arm, meaning one configuration of the case. The mode `with-without` adds a second arm, the no-plugin baseline. If the option is not passed, the mode is decided separately for each case. Plugin evals are available in Claude Code v2.1.269 or later.